**Q: Bazel rebuilds whenever I alternate builds with Claude Code. Started after 2.1.347. Fix?**

Claude Code 2.1.347 changed Claude's `PATH` to support its new `rm` check, which on macOS, Linux and WSL refuses to remove your home folder, the whole disk or a top-level system folder. If Bazel 8 or earlier rebuilds as you and Claude take turns, set both of these options in Bazel's config:

```
--action_env=PATH=<your PATH>
--host_action_env=PATH=<your PATH>
```

Replace `<your PATH>` with your own `PATH` value. Anthropic's changelog gives this fix for Bazel 8 or earlier and names both options, so add the two together.